Placing Claude for Government users in organizations according to their directory group requires a SCIM connection first, since the console hides the relevant controls until then. Once connected, the tenant administrator uses the section named **Provisioning rules (SCIM)**. A group missing from its picker may simply not have synced from the identity provider yet. Edits there reach beyond newcomers: adding a rule, removing one, or changing the order can move people who already belong to an organization.